Two days before shipping an update to her tutoring app, release manager Hana notices that some class and method names in the team's code were copied from notes written months earlier. She wonders whether those names can still be trusted.

The Meeting SDK Android runbook in the partner-built Zoom plugin for Claude tells her to check them. It warns that "SDK/API names can drift by version" and says to validate current names against the docs or raw docs before release. A name that was right for one version may differ in another.

The runbook lists official docs for this check, at https://developers.zoom.us/docs/meeting-sdk/android/ and https://marketplacefront.zoom.us/sdk/meeting/android/index.html. It also lists raw docs in the repository:

```
raw-docs/developers.zoom.us/docs/meeting-sdk/android/
raw-docs/marketplacefront.zoom.us/sdk/meeting-sdk/android/
```

Hana has her team compare each name with these before the release goes out.